Underneath the `ant` Claude Platform CLI is the Anthropic Go SDK, found at github.com/anthropics/anthropic-sdk-go, on which the CLI is built. A contributor working in the anthropics/anthropic-cli repository can swap in another version of that SDK. The contributing guide assigns this task to the `./scripts/link` script, shown here taking a version from a repository:

```sh
$ ./scripts/link github.com/org/repo@version
```